**Q: Where do I register a listener for Claude's clarifying questions in the Claude Agent SDK? I can't find a dedicated question handler.**

Questions arrive through the same callback that handles tool approvals: `canUseTool` in TypeScript, `can_use_tool` in Python. When Claude calls its `AskUserQuestion` tool, your callback fires with the tool name set to `AskUserQuestion`. The first step is therefore to pass that callback in your query options. In Python:

```python
from claude_agent_sdk import ClaudeAgentOptions


async def handle_tool_request(tool_name, input_data, context):
    # tool_name is "AskUserQuestion" when Claude asks a question
    ...


options = ClaudeAgentOptions(can_use_tool=handle_tool_request)
```

In TypeScript the option key is `canUseTool`.